**`throw new Error(...)` in a TypeScript MCP tool handler**

`throw new Error(...)` is how the TypeScript weather server example for the Model Context Protocol (MCP) reports that a request to the weather service failed. The thrown error arrives at the client as a tool result marked as an error, which lets the model see what went wrong. In `get_forecast`, where `makeNWSRequest` is the server's helper for calling the weather service, the check reads:

```typescript
const forecastData = await makeNWSRequest<ForecastResponse>(forecastUrl);
if (!forecastData) {
  throw new Error("Unable to fetch detailed forecast.");
}
```